**My understanding is that Claude Haiku 4.5 got structured outputs a few weeks after the original beta, and that Microsoft Foundry was included. Do I have that right?**

Yes. Anthropic's update of December 4, 2025 said that structured outputs, the feature that makes API responses match a developer's JSON schemas or tool definitions, had become available on Claude Haiku 4.5. The update listed two places where it was supported: natively on the Claude Developer Platform, and in Microsoft Foundry. That came after the November 14, 2025 public beta for Claude Sonnet 4.5 and Opus 4.1, when Haiku 4.5 support had been described as coming soon.